**Why a schedule ended after an agent was destroyed**

Picture removing an old agent with Terraform and finding that its scheduled deployment is archived too. That is how the Anthropic Terraform provider handles Claude Managed Agents: deployments are archived together with their agent, and the agent's archiving is permanent. The way to save a deployment is to move it to a new agent first. The resource with this cascade is `anthropic_beta_agent` (beta). Destroying only the `anthropic_beta_deployment` resource archives it for good and ends its schedule. A resource whose deletion protection is on raises an error and isn't destroyed.